An application that sends Claude API requests to several model classes can't assume that earlier thinking is preserved in the same way everywhere. Claude Opus 4.5 retains all prior thinking by default, for example, and Claude Haiku 4.5 retains only the current turn's. The recommended fix is to state the behavior in the request: add the beta context editing strategy `clear_thinking_20251015` and give its `keep` parameter an explicit value.